Working alone on a data-cleaning agent for a small museum's catalogue, Olu has no use for a team of helper agents. He only wants the one agent to check with a smarter model now and then. He worries that the word "multiagent" means he must invent at least one specialist to get that.

He does not. In Claude Managed Agents, the advisor (a more capable model consulted mid-turn) is declared in the `multiagent` roster, and a roster holding nothing but the advisor entry is valid. The agent consults the advisor and spawns no subagents. With the Python SDK `anthropic>=0.121.0`:

```python
import anthropic

client = anthropic.Anthropic()
agent = client.beta.agents.create(
    name="catalogue_cleaner",
    model={"id": "claude-sonnet-5-5"},
    system="Clean catalogue records. Consult the advisor tool before schema changes.",
    tools=[{"type": "agent_toolset_20260401"}],
    multiagent={
        "type": "coordinator",
        "agents": [{"type": "advisor", "model": "claude-opus-5-5"}],
    },
    betas=["managed-agents-2026-04-01"],
)
```

The block's type stays `"coordinator"` even with that single entry.